Last in the user prompt is the agreement itself: Anthropic's Python sublease example for Claude Opus 5.6 places the document after the label "Sublease agreement text:". Before it stands a format sample, `<parties involved>` holding the bullet `- Sublessor: [Name]`. Further up are the topics to cover, one per line:

```python
details_to_extract_str = "\n".join(details_to_extract)
```

Those lines follow the opening words "Summarize the following sublease agreement. Focus on these key aspects:". The example's `summarize_document()` function assembles all of these pieces into a variable named `prompt`.